An Atlassian API token is the credential for the Claude Tag Jira & Confluence connector. To create one, sign in to Atlassian as the dedicated account made for Claude and go to id.atlassian.com/manage-profile/security/api-tokens. For the **Jira & Confluence** entry, the token is created without scopes. Atlassian displays the value a single time, so save it in a place where it can be retrieved later.